`event.error` carries the message of a `session.error` event on a self-hosted Claude Managed Agents stream. Python code checks that it's present before reading `message`, and falls back to `"unknown"`:

```python
for event in stream:
    match event.type:
        case "session.error":
            error_message = event.error.message if event.error else "unknown"
            print(f"\n[Error: {error_message}]")
```

The case has no `break`. The server can retry a model call that failed and still finish the turn, so the loop reports the error and goes on reading from `stream`, which `client.beta.sessions.events.stream(session_id)` opened.